`examples/run1-toml/RULEBOOK.md` is a file in the GitHub repository anthropics/code-migration-kit-with-claude-code, titled "Translation Rulebook — Python (toml 0.10.2) → TypeScript". It belongs to a folder of run artifacts preserved from the kit's first dogfood run, which migrated toml 0.10.2, an MIT-licensed PyPI package by uiri and contributors. The folder's README states that these files are not runnable demos, and that the toml package was analyzed but never vendored into the repository.